Kofi's Python assistant for a bike repair shop gets halfway through a job. Claude asks to use one of the tools on his Model Context Protocol (MCP) server, and then nothing happens, because his app has no code that carries the request over and runs it.

He needs a `call_tool()` method on his MCP client wrapper class, as built in the Claude Academy course "Introduction to Model Context Protocol". The method passes the tool name and the input parameters, which Claude provides, to the session's own `call_tool()` method. The session is the MCP Python SDK's connection to the server.

```python
async def call_tool(
    self, tool_name: str, tool_input: dict
) -> types.CallToolResult | None:
    return await self.session().call_tool(tool_name, tool_input)
```

`tool_name` is a string and `tool_input` is a dict. The return type is `types.CallToolResult | None`. Kofi's application returns the result to Claude.